A gift-shop developer notices that shoppers type whole sentences, such as asking what to buy a child who might enjoy science, and his keyword filter handles them poorly. He has already loaded embedded product descriptions into a Pinecone index.

The Claude Cookbook's February 2024 Python notebook "Retrieval-augmented generation using Pinecone" retrieves by meaning. It embeds the natural language question with Voyage AI and queries that vector against the populated index, which returns semantically similar product descriptions.

```python
USER_QUESTION = (
    "I want to get my daughter more interested in science. What kind of gifts should I get her?"
)
question_embed = vo.embed([USER_QUESTION], model="voyage-2", input_type="query")
results = index.query(vector=question_embed.embeddings, top_k=5, include_metadata=True)
```

`vo` is the Voyage client and `index` is the Pinecone index. The question uses `input_type="query"`. In the notebook's output, the first match is a children's science experiment kit. Claude can then answer using the retrieved information.